**Auto mode allow rules in Claude Tag**

An auto mode allow rule pre-approves one action in the sessions of a Claude Tag scope, meaning a Slack channel, a workspace or the whole organization. Claude then runs that action there without its permission checker stopping it, and the checker continues to review every other action. Keep each rule narrow: once it's added, Claude performs the actions it names in every channel the scope covers, with nobody approving them in the moment.